"Onboard a customer who applies to Anthropic" is a five-step flow for Enterprise Frontier Safeguards (EFS) on Claude Platform. It takes the place of the first three standard onboarding steps: checking eligibility, creating and marking the user profile, and waiting for Anthropic's approval. The flow ends with the platform adding the user profile ID to every request. Up to that final step, the platform serves the applicant as a customer without EFS.